**Q: New here. Since every Claude artifact has a link, can my coworkers already open mine? If not, how do I let them in?**

They can't yet. An artifact (a doc, deck or other work Claude builds beside your chat) has its own page and link, but other people can't open it until you share it.

Click **Share** at the top right of the artifact and choose what each person can do. The people you invite need a Claude account.

On Team and Enterprise plans, you can also share with everyone in your organization. Anyone there can then open it, even people you didn't send the link to, so check what's in it first. An owner of your organization decides whether you can share outside it.